**Which inbound port does Claude connect to for computer use?**

*Our network person asked what Claude needs opened so it can reach the sandbox desktop.*

Claude makes no direct connection to the computing environment when you use the computer use tool. Your own application sits in the middle and does four things:

1. It receives Claude's tool use requests.
2. It translates them into actions in your computing environment.
3. It captures the results, such as screenshots and command outputs.
4. It returns those results to Claude.

With `computer_toolset_20260801`, the requests arrive as `tool_use` blocks in a Messages API response, and the results go back as `tool_result` blocks in the next `user` message. What Claude learns about the desktop comes from what your application sends back.